A solo developer wiring Claude into a book-club app has started a personal cheat sheet of endpoints and SDK tips, which he feeds to his coding assistant and forgets to refresh. Anthropic already publishes a package for this purpose. The Claude API skill is an open-source Agent Skill, meaning a bundle of instructions and resources that Claude draws on when relevant. It supplies Claude with up-to-date API reference material, SDK documentation, and best practices for eight programming languages.

There are two ways to get it. Claude Code ships with it bundled, so a developer working there already has it. It can also be installed from Anthropic's skills repository at https://github.com/anthropics/skills. This developer works in Claude Code, so he can retire the cheat sheet and ask for the integration code directly.